**Grouping sentences by meaning**

The highest quality chunks for Retrieval Augmented Generation (RAG) can come from analyzing meaning and the relationships between sentences. The usual steps are separating the text into sentences, applying natural language processing (NLP) to measure how semantically similar they are, and collecting related ones together. Heavy computation and a harder implementation are the costs, and most applications, including RAG with Claude on Vertex AI, can do well enough with simpler methods. This most sophisticated approach is semantic-based chunking.